**Code review: Python request filter for an MCP server called by Anthropic**

The submitted function decides whether a tool call arriving at our MCP server is trusted. `PINNED_JA3` is a TLS fingerprint that the author recorded from an earlier request.

```python
from ipaddress import ip_address, ip_network

ALLOWED = [ip_network(n) for n in (
    "160.79.104.0/21",
    "153.61.208.0/20",
    "34.162.46.92/32",
    "34.162.102.82/32",
)]

def is_our_traffic(source_ip, ja3, PINNED_JA3):
    ip = ip_address(source_ip)
    return any(ip in net for net in ALLOWED) and ja3 == PINNED_JA3
```

**Keep the first two entries.** `160.79.104.0/21` and `153.61.208.0/20` are Anthropic's outbound IPv4 ranges, the fixed addresses from which it sends requests such as tool calls. On our side they are incoming traffic. An entry is needed here because this server restricts callers with an allowlist; a server with no such restriction on Anthropic services like MCP connectors would need no change.

**Delete the two `/32` entries.** Anthropic has phased them out and no longer uses them. Please search our other rule sets for the remaining three retired outbound addresses as well: `34.162.136.91/32`, `34.162.142.92/32` and `34.162.183.95/32`.

**Drop the fingerprint comparison.** TLS fingerprints such as JA3 or JA4 are not a way to identify these requests. Anthropic can ship a software update that changes the fingerprint at any time, and this function would then reject legitimate calls.

**Rename the function and add another check.** The name `is_our_traffic` claims more than the code proves. Every Anthropic customer shares the outbound ranges, so a match establishes that the request passed through Anthropic and reveals nothing about which customer sent it. The address test cannot be the server's only access control.